`/status`, a command run at the Claude Code prompt, is where you verify an environment variable change while troubleshooting Claude Models on Google Cloud (Anthropic managed), the Claude API that Anthropic runs through your Google Cloud project. Restart Claude Code after you change a variable such as `CLAUDE_CODE_USE_ANTHROPIC_GOOGLE_CLOUD`, then run `/status` and check that the change is visible there.